UI5 is a plugin in the Claude marketplace, listed at claude.com/marketplace/plugins/ui5. Its listing describes it as a "SAPUI5 / OpenUI5 plugin for coding agents" and also as a "SAPUI5 / OpenUI5 plugin for Claude," so it is aimed at developers who build with either SAPUI5 or OpenUI5 and want Claude to assist with that work. The marketplace page offers an install option and a link to view the plugin's source.